# How to send a teammate to one event in a Managed Agents session

Claude Managed Agents is a beta offering on the Claude API and on Claude Platform on AWS, and its beta header is `managed-agents-2026-04-01`. These steps use the session viewer in the Claude Console, so both of you need to be a Developer or an Admin.

1. **Open the session.** Select it on the Console's Sessions page, or use the `ant` CLI command below, which can either launch the same viewer or let you follow the session in your terminal.

   ```
   ant beta:sessions connect
   ```

2. **Find the event.** In the Inspector side panel, choose the Events tab. It lists the raw events for the current thread, all of them, ordered as the server sent them. Select an event to read its JSON.

3. **Look at the deltas, if they apply.** When a message streamed while you had the page open, it also has a Deltas view showing its event deltas.

4. **Build the link.** Append this query string to the session URL, replacing the placeholder with the event's ID:

   ```
   ?event={event_id}
   ```

   The viewer then opens positioned on that event.

5. **Know what stays stored.** A session is a stateful resource whose transcript remains until you delete it. Zero data retention (ZDR) eligibility doesn't extend to Managed Agents, apart from self-hosted Managed Agents under Legacy ZDR.